An online stationery shop asks Claude to recommend pens and then runs text matching over the paragraph to find product names. The whole paragraph also appears on the page, so anything Claude writes reaches the shopper. The developer wants only catalog items to show up.

Structured outputs on the Claude API fit this goal. They are a guardrail for non-promptable offerings, which need limits that the product enforces. Claude returns values such as product IDs, the shop's code looks them up, and the shopper sees the shop's own data instead of free text.

Two cautions apply. An open text field in the schema, such as a "why we picked this" note, isn't a limit. And if the shop uses a customer-managed key, the developer should check what it turns off or changes, because that includes structured outputs with some models.